**List Plugin Shares (Claude API)**

List Plugin Shares returns the shares that the owner of a member-owned Plugin has given out, with the most recently granted share first. Each share has one of three recipients: every member of the organization, an RBAC Group, or one member. The endpoint concerns Plugins that a member owns.

```
GET /v1/organizations/plugins/{plugin_id}/shares
```